**Why does `/ip-legal:portfolio --add` ask for two owners? Isn't that the same question twice?**

They are different questions. When you add an asset with the portfolio skill in the ip-legal plugin of Anthropic's claude-for-legal repository, the first owner requested is the record owner, the registered entity name stored in the register's `owner` field. The skill asks for it because it matters for §8 filings (the Declaration of Use for a US trademark) and for assignments.

The business owner is captured separately, in `business_owner`. It identifies who the asset matters to inside the business, such as a product line or a brand manager.